**How to Start a `/debug` Session in the Engineering Plugin**

The Engineering plugin from Anthropic's knowledge-work-plugins repository is designed primarily for Cowork, Anthropic's agentic desktop application, and it also works in Claude Code. These steps cover opening a session with its debug skill.

**1. Confirm that the situation fits.** The skill is meant for cases where you have an error message or stack trace, where you would say "this works in staging but not prod" or "something broke after the deploy", or where behavior diverges from what you expect and the cause isn't obvious.

**2. Run the command.** The usage is:

```
/debug $ARGUMENTS
```

The argument is an error message or a problem description.

**3. Describe the problem.** The skill asks you to tell it about the issue and says that any of these inputs help:

- an error message or stack trace
- steps to reproduce
- what changed recently
- logs or screenshots
- expected versus actual behavior

**4. Paste errors verbatim.** The skill's advice is to share error messages exactly and not to paraphrase them, because the exact text matters.

**5. Say what changed.** Recent deploys, dependency updates, and config changes are named by the skill as top suspects, so mention any that you know about.

**6. Add conditions.** Context such as "This works in staging but not prod" or "Only affects large payloads" narrows things down fast, according to the skill's tips. If the failure appears only in one environment or only for one kind of input, include that detail.